`user.message` and `user.define_outcome` are the only event types allowed in `initial_events`, the list that seeds a session at creation in Claude Managed Agents (beta). Two count limits govern that list. Its total length is capped at 50 events, and no more than one of those may be a `user.define_outcome`. Should a second `user.define_outcome` appear, the create request is rejected with status 400. Every other event type is refused.